`view` is the argument of the Anthropic Terraform provider's `anthropic_beta_memories` data source that decides whether each memory listed from a memory store includes its `content`. It accepts two values, "basic" and "full". The default is `basic`, which sets `content` to `null`. Choosing `full` includes the content, and a page then holds at most 20 items.

```hcl
data "anthropic_beta_memories" "example" {
  memory_store_id = "memstore_..."
  view            = "full"
}
```